**`503` on a Claude Tag Bundle change**

A `503` response to a request that changes a Claude Tag Bundle means the Activity Feed might not match what was stored. In the Claude Tag API (beta, Claude Enterprise only), the mismatch depends on the part being changed:

- **Repositories:** an event can be recorded with an empty list of repository changes.
- **Plugins:** no event might be recorded.
- **Credentials and domain entries:** events can be recorded even if nothing was stored.

Confirm the result by reading the Bundle's repository lists, plugin list, credential list, or domain entries.